**I need extra HTTP headers on model requests, and I'd rather generate them with a script than hardcode them. Does the TypeScript Agent SDK support that?**

Use the `customHeadersHelper` setting, which Claude Agent SDK for TypeScript 0.3.341 added. Its value is a command, and that command prints HTTP headers as JSON.

The printed headers are added in two places: to model requests, and to requests to a Claude apps gateway. Write your script with both destinations in mind, since headers meant for one are added to the other as well. Make sure the command's output is JSON, and use SDK version 0.3.341 or newer.